Governance services, a governance service report and a governance strategy are the subjects named by three tools in a Claude marketplace plugin listing. The first two are covered by `fetch_governance_services` and `fetch_governance_service_report`, while the third appears in `delete_governance_strategy`. These tools are exposed by the MuleSoft MCP server, the Model Context Protocol server behind the MuleSoft plugin.